**How to move a Claude support chatbot from Streamlit to a deployable service**

A prototype customer support agent on the Claude API can consist of Python functions called inside Streamlit, a Python framework used here for the chat interface. Deploying Claude as a real-time support chatbot takes more than that: it requires an API service. The work divides into two steps.

**Step 1: Create an API wrapper.** Put a simple wrapper around your code so that it becomes an HTTP service. Flask and FastAPI are two example choices for doing this in Python. The service could accept the user's input and return the Assistant response in its entirety. While designing it, consider giving it these three characteristics:

- **Server-Sent Events (SSE).** SSE lets the server stream responses to the client in real time. When an LLM is generating the text, this gives the customer a smooth, interactive experience.
- **Caching.** Adding a cache can shorten response times and cut out API calls that are not needed.
- **Context retention.** The service keeps the conversation's context when a user navigates away and later comes back, which is important for continuity.

**Step 2: Build a web interface.** Customers need somewhere to type and read, so implement a user-friendly web UI for interacting with the Claude-powered agent.

Once both steps are done, the customer talks to the web UI, the web UI sends input to the HTTP service, and the service runs the chatbot code that calls Claude.